**Go SDK: where does the cache marker go if I want my tools and system prompt cached?**

*My Go service sends the same tool definitions and a long system prompt on every Claude API call. Do I have to mark each piece for caching separately?*

One marker is enough. In the Anthropic Go SDK, the `System` field of a message request is a slice of text blocks, `[]anthropic.TextBlockParam`. Each block can carry a `CacheControl` value, the marker used for prompt caching. Set it on the last block in the slice, and the tools and system prompt are cached together.

```go
System: []anthropic.TextBlockParam{
    {Text: rolePrompt},
    {
        Text:         referenceText,
        CacheControl: anthropic.NewCacheControlEphemeralParam(),
    },
},
```

Here the marker on `referenceText`, the final system block, covers the tools along with the system prompt.